**Q: Since it's Microsoft Foundry, I figured every Claude model runs on Azure. But I can't get Azure hosting for Claude Opus 5.6. What am I missing?**

Some Foundry models run only in the hosted on Anthropic option, meaning on Anthropic infrastructure, and Opus 5.6 is among them. The full list, with default deployment names:

- Claude Fable 5.2, 5.1 and 5: `claude-fable-5-2`, `claude-fable-5-1`, `claude-fable-5`
- Claude Mythos 5.2, 5.1 and 5, each with limited availability: `claude-mythos-5-2`, `claude-mythos-5-1`, `claude-mythos-5`
- Claude Opus 5.6, 4.7 and 4.6: `claude-opus-5-6`, `claude-opus-4-7`, `claude-opus-4-6`
- Claude Opus 4.5, deprecated: `claude-opus-4-5`
- Claude Sonnet 4.6: `claude-sonnet-4-6`

For Azure hosting or a US Data Zone deployment, choose a model hosted on Azure, such as Claude Opus 5.5 (`claude-opus-5-5`).